`sso_login_initiated`, `sso_login_succeeded` and `sso_login_failed` are the activity types that the Claude Compliance API feed (`GET /v1/compliance/activities`) uses for SSO (single sign-on) sign-in. The first records that a user started an SSO sign-in flow, the second that a user successfully signed in with SSO, and the third that an SSO sign-in attempt failed. Each has an optional, nullable `idp_connection_id` field that identifies an identity provider connection.

```
GET /v1/compliance/activities?activity_types[]=sso_login_initiated&activity_types[]=sso_login_succeeded&activity_types[]=sso_login_failed
```